**Managed settings require approval** is a prompt in interactive Claude Code terminal sessions for developers signed in to an Enterprise Admin Console organization. Before using certain console settings, such as the gateway's address or the provider's base URL, Claude Code asks the developer to approve them. Selecting **Yes, I trust these settings** gives the approval. Declining makes Claude Code exit, and it asks again at the next start. The prompt doesn't appear in `claude -p` or in the VS Code extension, which both use the settings immediately.